A data analyst has consolidated his agent's history once and cannot tell how much of the result came from his wording and how much from the conversations. Anthropic's "Agents that remember" workshop at Code with Claude 2026 proposes experiments for Dreaming, the Claude Managed Agents batch job that turns a memory store and transcripts into a new store.

He begins by asking how the files were reorganized compared with the live store, and whether anything is surprising. Next he reruns `ant beta:dreams create` with different `--instructions`, the optional steering prompt that shapes how extracted material is organized. He then creates more sessions with the memory store attached, runs Dreaming over them, and observes how it modifies the memory and how that changes when the instructions change. In the Console, the **Memory Stores** page lets him compare the output stores against one another.